**Getting a board-ready nonprofit report from the first request**

Foundation program officers see dozens of reports, so a nonprofit asking Claude for one should spell out the standard it expects. The request works well when the writer introduces their role and organization, identifies the readers (board, major donors, foundation funders) and explains what the uploaded files contain. It should also enumerate the wanted parts, from an executive summary and charts through narrative, demographics and finances to goals for the coming year, and state the design level and tone. Together these elements make up a strong impact report prompt for Claude.